**Q: I have three workspaces in the Claude Console for offering ZDR on Covered Models. How does a request actually end up in the right one? Do I need three API keys?**

A key per workspace is one of two options. Create an API key in each workspace, or, if you use a key scoped to your organization, send a workspace ID header on each request instead. Either way, your product makes the routing decision: for each Covered Model request, it chooses the workspace based on whether that customer is eligible for zero data retention (ZDR). This is the Legacy ZDR setup. On Claude Platform on AWS or Claude Models on Google Cloud (Anthropic managed), specify the workspace on each request instead of creating a key for each workspace.